"Can the conversations come to us instead of us fetching them?" asks a developer at a ski resort operator. Her dashboard of common staff questions to Claude is fed by a loop that polls the Compliance API, and she would prefer new transcripts to arrive on their own.

An always-allow Inference hooks server is the push-based alternative to polling the Compliance API. With Inference hooks, which only Claude Enterprise organizations can use, Anthropic sends a signed HTTPS `POST` containing the conversation transcript to a server the organization hosts, for each governed request. She hosts that server at a public `https://` URL, has an administrator set it as the endpoint, and makes it answer `{"action": "allow"}` every time, storing the frame (the request body) once the reply is sent. A server that accepts everything also accepts unsigned requests, so signature verification should be added before enforcement.